Pop Ups & Forms - Poptin is a plugin listed in the Claude marketplace and made by Poptin. It does two kinds of work on the popups and forms a user already has in Poptin. The first is analysis of how those popups and forms perform. The second is management: renaming them, pausing them, resuming them, moving them to another domain, or deleting them. All of the listed management actions apply to existing popups and forms.